`baseUriDomains` has no effect on an MCP App in Claude. A developer who sets it in `_meta.ui.csp`, the object where a `ui://` resource declares the external origins it needs, finds that Claude ignores the value. The base URI remains on the app's own origin whatever the field contains.